# Anatomy of the request that starts a session

One cURL command starts a session in Claude Managed Agents. This page takes it apart.

```bash
curl -X POST https://api.anthropic.com/v1/sessions \
  "${HEADERS[@]}" \
  -d '{
    "agent": { "type": "agent", "id": "agent_abc123", "version": 1 },
    "environment_id": "env_abc123",
    "async_tools": { "type": "enabled" }
  }'
```

The first line gives the method and the endpoint. On the second line, `HEADERS` is a bash array of `-H` options shared by all Managed Agents calls, among them `anthropic-beta: managed-agents-2026-04-01` and `anthropic-version: 2026-10-21`.

The `agent` field appears here in object form, which carries a `type` of `"agent"`, an `id` and a `version`. A shorter spelling gives the ID alone as a string:

```json
"agent": "agent_abc123"
```

Whichever spelling is used, the ID has to come from an earlier `POST /v1/agents` call, because a session cannot refer to an agent that has not been created.

Notice what the body lacks: it has no `model`, `system` or `tools`. Under this beta, those three are top-level fields of the agent. A session that must differ from its agent uses a third form of `agent`, called `agent_with_overrides`, which applies to that session only.

The remaining two fields are brief. `environment_id` names the environment, and `async_tools` is set to `{"type": "enabled"}`.

The response is an object that begins with the new session's ID, such as `{"id": "sesn_abc123", ...}`.